**Q: Can I pay for Claude Ultra with something other than a card?**

It depends on where you subscribe. Claude Pro, Max, and Ultra subscriptions purchased on the web accept only credit or debit cards, with no alternate payment methods. For a subscription made through Claude for iOS or Claude for Android, the Apple App Store or Google Play handles the payment and determines which payment options are available. In that case you manage the payment method through your app store account, while a web subscription's card is managed in Claude under Settings > Billing.